**We're about to start tuning our Claude API prompt in rounds against an eval score. Anything to do before kicking off?**

Run the eval health checklist once more before round 1. What you describe is a hillclimb: repeated rounds of changes guided by the eval's score. Over a broken eval, a hillclimb multiplies the misdirection, so you "improve" an artifact and ship nothing. The checklist should also be rerun before the first full paid pass, which makes two checkpoints in all. The time is well spent, since an hour of auditing up front routinely saves days of chasing phantom differences.